After a safety classifier on some Claude models declines a request, another model can be tried, and the retry can run in either of two places. If the API itself should handle it within the same call and send back a single response, the feature is server-side fallback. If the retry should run in the Anthropic SDKs against a list of fallback models you supply, use the middleware called client-side fallback.